**Do we have to invent our own scheme for who gets which spend limit before rolling out Claude Enterprise?**

No, you can borrow one. The Claude Enterprise consumption guide recommends defining consumption tiers by role type before rollout, and it names three: light, standard and power. With tiers in place, spend caps get assigned and adjusted consistently across groups.

When you place a group in a tier, consider which surfaces, meaning which Claude products, its members work in. Chat is the lighter surface, while Claude Code and Cowork consume more per session, so a group that mostly chats and a group that works in Claude Code have different consumption profiles.